**Q: Last time I proposed a change to MCP, I wrote the whole thing up as a GitHub issue. Is that still how SEPs get submitted?**

No. SEP-1850, accepted on 2025-11-28, replaced the GitHub Issues-based process for Model Context Protocol (MCP) proposals, known as SEPs, with a workflow built on pull requests. A proposal became a markdown file stored in the `seps/` directory of the MCP specification repository, and SEP-1850 made that file-based approach the canonical way to author, review and accept SEPs.

An issue is still allowed as an optional place for early discussion, but the authoritative text is the file in `seps/`. SEP-1850 is Final and kept as a historical record, so it does not reflect protocol changes made after finalization.